**Q: Do I have to memorize separate permission schemes for environments, vaults and memory stores on Claude Platform on AWS, or is there some logic to it?**

One pattern covers the top-level routes of all three Claude Managed Agents resources, which live under `/v1/environments`, `/v1/vaults` and `/v1/memory_stores`. The method and path give you the verb of the IAM action:

| Request | Verb | Example action |
| --- | --- | --- |
| `POST` on the collection | Create | `CreateEnvironment` |
| `GET` on the collection | List | `ListVaults` |
| `GET /{id}` | Get | `GetMemoryStore` |
| `POST /{id}` | Update | `UpdateEnvironment` |
| `POST /{id}/archive` | Archive | `ArchiveMemoryStore` |
| `DELETE /{id}` | Delete | `DeleteVault` |

Join the verb to the resource name, which is plural for List. Archive and Delete are distinct actions, so allowing `ArchiveVault` does not allow `DeleteVault`.